The acquisition closed on Friday, and the chief of staff to the CEO of a logistics company needs to know what belongs on the calendar for the first month. The value-creation-plan skill in Anthropic's anthropics/financial-services repository, within the private-equity plugin, has Claude prioritize the first 100 days post-close in three phases. Days 1-30 are labeled "Stabilize & Assess" and hold five items. The first is management alignment and retention, which means signing employment agreements and setting compensation. Next come quick wins: pricing, obvious cost cuts and low-hanging fruit. The phase also includes a detailed operational assessment by function, a customer communication plan, and setting up reporting and KPI (key performance indicator) dashboards. Finalizing the strategic plan and launching the top initiatives are placed later, in Days 31-60.